Claude Mythos models are missing from two platforms' lists for async tools, the Messages API feature that reports a slow tool call as running and sends the result later. Neither Claude Platform on AWS nor Microsoft Foundry (hosted on Azure) lists Claude Mythos 5.2, 5.1 or 5. The Claude Fable family has a smaller gap: Microsoft Foundry (hosted on Azure) is the only platform whose list includes no Fable model.